A row 10 placeholder in the Compliance API's daily Security posture check stands in for a missing activity: the endpoint shows an attestation, and your store has nothing for that security control or only activities older than `attested_at`. Its key has two parts, the control and `attested_at`. Outside your first run for the organization, re-read the Activity Feed before storing it. Begin at your newest stored activity for the control, or at `attested_at` inclusive when you have stored none. The 15 days you wait for an arrival count from `attested_at`.